**Q: How far should a cache of Claude Tag channel settings trust `updated_at`?**

Use it as a prompt to refetch. In the Claude Tag API, a beta for Claude Enterprise organizations only, a Slack channel's `updated_at` moves when a setting changes through the API, in claude.ai, or in Slack. It can also move for a change that no response reveals, so a later value doesn't prove that a setting differs. Read the channel again and compare. The reverse has gaps too: the timestamp might stay put when a person changes the reply mode of a channel shared across workspaces of a Slack Enterprise Grid, and attaching or detaching a Claude Tag Bundle doesn't move it by itself.